To demonstrate both states of a session-level switch, a script can do heavy work first, flip the switch, and then ask something light in the same conversation. Reusing one agent object keeps the earlier findings in its message history for the follow-up:

```python
agent = ModeAgent(MODEL)
print(agent.turn(task))
agent.set_mode(False)
print(agent.turn("Briefly summarize what you found above, no fan-out needed."))
```

These lines close the entry point of Claude's Python orchestration mode example, where the mode governs default fan-out to subagents and starts out on.